**Minimum body for creating a Managed Agent? Any length caps on the text fields?**

Two fields are mandatory in the CreateAgent request of Claude Managed Agents, a beta API that uses the `managed-agents-2026-04-01` header: `name` and `model`. The smallest body looks like this:

```json
{ "name": "release-notes-writer", "model": "claude-opus-5-6" }
```

The `name` string has to be between 1 and 256 characters long. You can leave out `description` and `system`. If you include them, `description` holds up to 2048 characters, and `system`, the agent's system prompt, holds up to 100,000 characters. All three caps are counted in characters.